**Question:** Reviewing a pull request and I found the string `clear_thinking_20251015`. What does it do, and where does it belong?

**Answer:** It is the identifier for thinking block clearing, which is part of context editing on the Claude Platform. Context editing is a set of strategies that automatically manage conversation context. It launched in beta on September 29, 2025, and at first it supported clearing older tool results and calls when approaching token limits. On October 28, 2025, Anthropic expanded it with `clear_thinking_20251015`, which enabled automatic management of thinking blocks. The digits in the name differ from the announcement date, so use October 28, 2025 if you are recording when the expansion was announced.